During code review on a bike-share app, a colleague asks why the TypeScript service still has a hand-written function that parses Claude's damage reports, checks each field and casts the result. The author is unsure which steps the SDK already covers.

With structured outputs, which make Claude's response follow a schema, the Claude TypeScript SDK splits the work in two. `zodOutputFormat()` transforms the Zod schema for the request. `client.messages.parse()` validates the response and puts the parsed result in `response.parsed_output`, typed to match the schema. The hand-written parsing and casting duplicate that second step.

```typescript
import { z } from "zod";
import { zodOutputFormat } from "@anthropic-ai/sdk/helpers/zod";

const DamageSchema = z.object({ bike_id: z.string(), rideable: z.boolean() });

const client = new Anthropic();

const response = await client.messages.parse({
  model: "claude-opus-5-6",
  max_tokens: 1024,
  messages: [{ role: "user", content: "Bike B-204 has a snapped chain." }],
  output_config: { format: zodOutputFormat(DamageSchema) }
});

console.log(response.parsed_output);
```